Platform engineer Yuki had been ignoring a warning in her gateway's startup output for weeks, since the service came up anyway. After she upgraded Claude Code, the process refused to start and printed the name of one entry from her policy.

The command involved is `claude gateway`, and the entry is a key under `desktop:` in the policy. Claude Code 2.1.300, released October 14, 2026, changed what happens when a `desktop:` policy key is one that Claude Desktop cannot use from a gateway. Earlier versions started with a warning. From 2.1.300, `claude gateway` stops at start and names the key.

The message tells Yuki exactly where to look. She takes the named key out of the `desktop:` policy, since Claude Desktop cannot use it from a gateway, and runs `claude gateway` again.